**Exercise: a market-briefing tool that answers too slowly**

*Scenario.* An analyst tool on the Claude API gathers material and writes briefings while the user waits. It runs at `high` effort, where effort is the setting that scales thinking and tool-call depth on models that expose it. Users complain about the wait, and the team also wants a lower cost per briefing. A developer proposes inserting the current elapsed time into `system` before every request.

*Questions.*
1. Which effort change deserves a test first, and what result is plausible?
2. Is showing Claude the elapsed time worthwhile?
3. Is the developer's method correct?

*Answers.*
1. Test `medium` and `low`. Briefings are research and knowledge work, where Anthropic's published runs found accuracy nearly flat across effort levels. There, `medium` equaled the accuracy of `high` at a noticeably lower cost, so `high` added nothing measurable. `low` traded a few points for a cost per task that was a third to a half lower. Reduced effort is also faster, which addresses the complaint directly. These figures are directional and vary by model release.
2. It is worth testing, because wall-clock time matters here. In the published runs, telling the model that time matters and letting it see the elapsed time shortened the runs and reduced cost per task. Scores fell by a small amount, so the team should validate the change on its eval before keeping it.
3. No. The clock is never delivered by rewriting `system`. It goes in as an additional message appended after the newest user message, and that message is a mid-conversation system message if the model accepts one.